Operators of a comic-book coloring pipeline see forty AI workers in one long list and can't tell which ones belong to a workflow run and which the coordinator called directly. A naming convention was tried and soon drifted.

Claude Managed Agents (beta) already marks the difference. Every session thread, where one agent does its work, has a `workflow_run_id` field. It is set only on threads that belong to a workflow run and is `null` on all others, which Python shows as `None`. This Python loop splits the list:

```python
for thread in client.beta.sessions.threads.list(session.id):
    if thread.workflow_run_id is None:
        print("not in a run:", thread.id)
    else:
        print("run", thread.workflow_run_id, thread.id)
```

The field is spelled `workflowRunId` in Java, `workflowRunID` in PHP, and `WorkflowRunID` in C# and Go.